**Where the Zoom Plugin documents Zoom Phone call handling**

A developer who plans, builds or debugs Zoom integrations with Claude can use the partner-built Zoom Plugin, found under `partner-built/zoom-plugin` in the GitHub repository anthropics/knowledge-work-plugins. When the work involves the call handling API of Zoom Phone, the relevant material sits among the references of the plugin's phone skill. That reference is titled "Call Handling API Patterns", and its file name is `call-handling-patterns.md`.